`organizationInstructions` is a string key in the managed configuration of Claude Desktop on third-party (3P) deployments, available since version 1.37937.0. Its text, up to 3,000 characters, is appended to Claude's system prompt, and Claude is told that these instructions take priority over a user's personal preferences. They are guidance that the model follows, not an enforced control, so the key does not guarantee an outcome.